Your caller identity is what a refusal's credit token is tied to on Amazon Bedrock, its bedrock-runtime variant, and Claude Models on Google Cloud (Google managed), since workspaces don't exist there. The token belongs to fallback credit redemption, which lets a retry on another model redeem it. Besides those platforms, the beta runs on Microsoft Foundry, Claude Platform on AWS, Claude Models on Google Cloud (Anthropic managed) and the Claude API itself.